**"The last run didn't start because some of its settings weren't accepted."**

This **History** warning appears on a Claude Code cloud scheduled task (research preview) when part of its configuration was rejected. Go to the task's detail page, open the menu next to its name, and select **Edit**. The dialog doesn't indicate which setting caused the problem, so review each one, including the task's name, prompt, model, repositories, environment, connectors, and triggers.